Tobias handles releases for an online shop. After triggering a rollout through his plugin's `deploy` skill, he switches windows and launches a polling script by hand, and about half the time he forgets.

A Claude Code plugin can start that script for him as a monitor, which is a shell command run as a persistent background process. Declared inline in `plugin.json`, it looks like this:

```json
{
  "experimental": {
    "monitors": [
      {
        "name": "deploy-status",
        "command": "\"${CLAUDE_PLUGIN_ROOT}\"/scripts/poll-deploy.sh",
        "description": "Deployment status changes",
        "when": "on-skill-invoke:deploy"
      }
    ]
  }
}
```

The array sits under `monitors` inside the `experimental` key. `command` points to `scripts/poll-deploy.sh` through the `${CLAUDE_PLUGIN_ROOT}` variable, wrapped in escaped quotes. `description` supplies the text for the task panel and notification summaries. Because `when` is `"on-skill-invoke:deploy"`, Claude Code starts `deploy-status` the first time the `deploy` skill runs, whereas the default `"always"` would start it at session start.